Because of a shared grammar pipeline, the data retention note for structured outputs (schema-following JSON responses on Claude Platform) extends to a second feature. That note gives qualified eligibility for zero data retention (ZDR): Covered Models are subject to restrictions, neither prompts nor outputs are stored, and the JSON schema alone is cached for as long as 24 hours from its last use. The second feature is strict tool use, which a developer enables by setting `strict: true` on tools.